**Claude Mythos 5.2 price list, with the prior version for comparison**

Claude Mythos 5.2 is priced below Claude Mythos 5.1 on each of these rates, given in USD per million tokens:

| Token type | Claude Mythos 5.2 | Claude Mythos 5.1 |
|---|---|---|
| Input | $8 | $10 |
| Output | $40 | $50 |
| Prompt cache reads | $0.20 | $0.25 |

The last row shows that cache reads have no single price. The rate depends on which model serves the request.